**Q: STS permissions for Enterprise Frontier Safeguards setup on Claude Platform on AWS: is `sts:GetWebIdentityToken` alone enough?**

It isn't. The IAM principal you sign in with needs a pair of AWS STS actions to set up Enterprise Frontier Safeguards (beta): `sts:GetWebIdentityToken` and `sts:TagGetWebIdentityToken`.

What you have to do depends on the policy. With `AnthropicFullAccess`, both actions are already included, so there is nothing to add for STS. With a policy you wrote yourself, grant both. These two come in addition to the `aws-external-anthropic` actions for storage, workspaces, and keys, and attaching a customer-managed key calls for that key's KMS permissions too.